**`prompt_cache_likely_expired` and `estimated_cache_write_usd` in Claude Code**

`prompt_cache_likely_expired` is `true` when the last response predates the session's prompt cache lifetime, or when a later compaction replaced the cached conversation. `estimated_cache_write_usd` estimates, in US dollars, the cost of writing `context_tokens` (the tokens the first request re-sends) to the prompt cache on the session's model, leaving out the response. `SessionStart` hooks receive both in Claude Code v2.1.251 or later, when `source` is `"resume"` or `"fork"` and Claude has responded at least once in the transcript.

```json
{
  "prompt_cache_likely_expired": true,
  "estimated_cache_write_usd": 1.1396
}
```